**How can I let a turn in progress finish before a Claude Code self-hosted runner shuts down?**

Set `--drain-wait-sec <n>` (`SELF_HOSTED_RUNNER_DRAIN_WAIT_MS`, in milliseconds; default `0`). Once the drain starts, the runner waits up to N seconds for each session's in-flight turn and background tasks to finish before terminating the child process. The drain starts on `SIGTERM`, unless `--defer-shutdown-max-min` is set. Raise your host's stop timeout too.

During the wait, a background task that has just finished still counts as running until the follow-up turn that reads its result starts, for at most the `SELF_HOSTED_RUNNER_BG_RESULT_GRACE_MS` window. This applies to self-hosted environments, in public beta on Team and Enterprise plans.